A deploy that announces its start and never announces its finish is assumed stuck after a set time, 30 min in the fictional web shop's policy, and that counts as an incident of its own. In the normal case, the period between the release bot's start and finish posts for a service, tracked through the `deploys` binding, is what counts as open. This is how the example ONCALL.md in Anthropic's oncall-kit defines a deploy window.